Stability and convenience pull in different directions for Go code that needs schema-shaped JSON from Claude. Describing the reply with a struct saves you from writing the schema, but that option is in beta in the Claude Go SDK and is reached through `client.Beta.Messages.New`. Writing the JSON schema yourself, as a raw schema, keeps structured outputs on the SDK's stable surface. The stable method that accepts such a schema is `client.Messages.New`.